# Troubleshooting the `ant` CLI and worker on macOS and Windows

This entry covers self-hosted sandboxes for Claude Managed Agents (beta). The worker is the process, started with the `ant` CLI, that runs an agent's tool calls on your host.

**`mkdir` fails when creating `/workspace` on a Mac.** The macOS root volume is read-only. Put the working directory under your home directory:

```bash
mkdir -p ~/workspace
ant beta:worker poll --workdir ~/workspace
```

When the agent uses skills, also add the directory's full path to its system prompt. Running `echo ~/workspace` prints that path.

**Tool calls run an older Bash than the one installed with Homebrew.** This is expected. On macOS the worker's bash tool runs the system Bash 3.2 at `/bin/bash`, regardless of newer installs. Every worker host, Linux or macOS, must have Bash at that exact path. A macOS host also needs preparation before sessions use memory stores.

**`ant` is not found after `go install`.** The command `go install github.com/anthropics/anthropic-cli/v2/cmd/ant@latest` requires Go 1.26.11 or later and places the binary in `$(go env GOPATH)/bin`. Add that directory to your path, then confirm:

```bash
export PATH="$PATH:$(go env GOPATH)/bin"
ant --version
```

Mac users can instead run `brew install anthropics/tap/ant`.

**You are on Windows.** Install the CLI inside Windows Subsystem for Linux (WSL) with the curl installer, which also serves macOS and Linux:

```bash
curl -fsSL https://platform.claude.com/install/ant.sh | sh
```

**Your code can't find the CLI sign-in on Windows.** If you signed in with `ant` inside WSL, run the code inside WSL as well so that it finds the sign-in.